**The `/standup` skill in Anthropic's Engineering plugin**

Anthropic's knowledge-work-plugins repository on GitHub contains an Engineering plugin, designed primarily for Cowork, Anthropic's agentic desktop application, and also usable in Claude Code. One of its files, engineering/skills/standup/SKILL.md, defines the `/standup` skill. Its job is to generate a standup update by pulling together a user's recent activity across their tools.

The skill's description names four occasions for using it: preparing for daily standup, summarizing yesterday's commits, PRs (pull requests) and ticket moves, formatting work into yesterday/today/blockers, and structuring a few rough notes into a shareable update. The file's front matter also carries an argument hint:

```
argument-hint: "[yesterday | today | blockers]"
```

Two modes of operation are defined. Standalone mode always works, with no connectors, the links between the plugin and outside tools. The user says what they worked on, and Claude structures that account into the daily standup format of yesterday, today and blockers, keeping it concise and action-oriented.

The second mode, which the skill calls "supercharged," applies when the user has connected their tools. Each kind of tool adds its own material. Source control contributes recent commits and PRs. A project tracker contributes ticket status changes. Chat brings in relevant discussions and decisions, and CI/CD supplies build and deploy status.